Twenty minutes before a review with a longtime client, a financial advisor named Priya wonders whether an assistant could get her ready using what her firm has on file right now, and not an export from last month.

Her firm keeps its client relationships in Wealthbox, a CRM (customer relationship management system) for financial advisors and wealth management firms. According to its listing in the Claude marketplace, the Wealthbox connector covers this case: "Ask Claude to prep for a client meeting, follow up on a deal, or update a record, and it works directly against your live CRM data."

With the connector added, Priya asks Claude to prep for the client meeting. The listing says Claude works against the live Wealthbox data, and it names two other requests she could make the same way: following up on a deal and updating a record.